**I work in finance, not engineering. Are there ready-made Claude plugins for someone like me, or are they all for developers?**

Finance is covered. Claude includes a growing library of plugins for common knowledge work: sales, finance, legal, marketing, HR, engineering, design, operations, data analysis, and more. Each plugin comes pre-configured with the skills and connectors relevant to its function, so you don't assemble them yourself.

Not every plugin comes from Anthropic. Some, such as Salesforce in Claude and Intuit QuickBooks in Claude, are built by partners and bundle the partner's own connectors and skills. The full collection of Anthropic-built plugins is on GitHub. Plugins can include local MCP servers that run on your computer, so install only from sources you trust.